**Two ways a Claude Managed Agents session waits on you**

An agent sometimes needs something from its operator before a tool call can finish. In Claude Managed Agents (beta, header `managed-agents-2026-04-01`), that wait takes two forms, and a monitor has to handle both.

**The idle wait.** The session goes idle, for example to wait for approval. The `session.status_idled` webhook fires, as it does every time a session goes idle, whatever the reason. The reason is found on the matching session event, which has the slightly different name `session.status_idle`. When that event's `stop_reason.type` is `requires_action`, the next move is yours, and the events that need an answer are listed in `stop_reason.event_ids`.

**The running wait.** When workflow runs are open, or when the session uses async tools, a tool call can wait for your answer while the session's status remains `running`. A monitor that looks only at idle sessions overlooks such a call. Answer each call when its event arrives.

Self-hosted sandboxes, which run on your own infrastructure, add one more case: an `agent.tool_use` event can be waiting for your sandbox to return the tool's result.

**Covering both forms.** Subscribe to the webhooks that mark a session as needing attention, and verify each delivery's signature. Deliveries can be missed, so pair them with a scheduled listing of your sessions that examines the idle ones. With async tools, extend that sweep to `running` sessions and look for calls that still await your answer.